Ben appended his plugin recommendation to the end of his CLI's status message, so stderr read something like `Build finished <claude-code-hint ... />`. He ran the tool through Claude Code several times and never saw an install prompt for his plugin, which is listed in `claude-plugins-official`.

The placement is the problem. The `<claude-code-hint />` tag, which a CLI writes so that Claude Code offers the user a plugin to install, must sit on a line of its own. Claude Code ignores a tag that is embedded in the middle of other text. Ben separates the two, finishing the status message first and then writing the tag as a full line:

```text
Build finished
<claude-code-hint v="1" type="plugin" value="example-cli@claude-plugins-official" />
```